**Unescaped fields in `pptxgenjs`: `pres.company` and layout titles**

`pres.company` and the `title` given to `defineSlideMaster()` are written into the XML unescaped by `pptxgenjs`, according to Anthropic's `pptx` skill (anthropics/skills on GitHub). An `&` in either, as in `"Harrow & Sons"`, leaves `docProps/app.xml` or the layout unparseable, and the skill's `validate.py` check fails. Write `&amp;` there, and in the matching `masterName`. The `title`, `subject`, `author`, section titles, `objectName`, notes and slide text are escaped automatically. The safe form of the example value is:

```js
"Harrow &amp; Sons"
```